**Capacity memo: an inventory assistant with a large tool catalog**

Our warehouse assistant runs on Claude Haiku 4.5 through the Claude API, with thinking enabled and a 200k-token context window. Staff keep one conversation open for a whole shift, and the tool list keeps growing. This memo sets out where the space goes and what we can change.

**What each new question adds.** A `user` turn that arrives after a tool use cycle has ended makes Claude generate a new thinking block. Claude Haiku 4.5 strips previous thinking blocks, so reasoning from earlier turns no longer counts against the window. Everything else from those turns does count, along with the thinking in the `assistant` turn being generated.

**The failure to plan for.** Because current thinking shares the window with the history, a nearly full conversation can hit the limit while Claude Haiku 4.5 is still reasoning. The output is then truncated inside the thinking block, and the turn has no text response. The interface must cope with a turn that has nothing to display.

**Fixed overhead.** Tool definitions count toward the window in every request that includes them. The tool search tool lets a request defer tool definitions, which cuts the space they consume. We propose adopting it for the catalog.

**If we change models.** Claude Haiku 4.5 has context awareness: the API injects tags that tell it how much of the window remains. Apart from Claude Sonnet 4.5, no other model receives those tags. To hand a different model an explicit budget we would use task budgets, a beta feature that works only on models that support it, so support has to be confirmed for any candidate.